A reviewing partner reads a grid cell that says "consent not unreasonably withheld" and asks how she can tell whether the contract really says that. The label alone gives her nothing to test.

The `tabular-review` skill in the `corporate-legal` plugin of Anthropic's `anthropics/claude-for-legal` repository answers with what it calls the verbatim rule. Any column whose type is not `verbatim` (the type that already returns an exact quote) must also capture, in a companion field, the exact quote from the document that supports its answer. The skill puts it this way: "The answer in the cell is the interpretation; the quote is the evidence." It regards a `classify` cell like the partner's as useless without the sentence it came from, since the reviewer's job is to check whether that reading is right.